**Making many calls to an MCP server without reconnecting**

Every `--cli` invocation of the MCP Inspector connects anew, which is awkward when several steps should share one session, when a log needs watching, or when an agent uses a server's tools partway through its session. A held connection solves this, with one limit: calls on it run singly, and a second shell targeting that connection waits until its turn comes. The command that keeps the connection open is `mcpdo`.